Claude models were authorized for FedRAMP High and DoD Impact Level 2 (IL2) workloads through Google Cloud's Vertex AI platform, Anthropic announced on April 2, 2025. FedRAMP is the Federal Risk and Authorization Management Program, a standardized approach to security assessment for federal cloud services. Anthropic said the two authorizations let federal civilian agencies and defense organizations use Claude while meeting their strict regulatory compliance requirements.